**Q: How do I know it's time to stop tweaking a single Claude prompt and break it into several requests?**

Two signs point toward a chaining workflow, the pattern of splitting one large task into smaller sequential requests. The first is a complex task that carries many constraints. The second is that Claude isn't consistently following all of the requirements in your prompt.

Both signs appear in a typical article-writing case. The prompt has accumulated a long list of "DO NOT" instructions, yet Claude sometimes still uses emojis or mentions being an AI. At that point, keep the original prompt as the first request, and add a second request that asks Claude to revise the article using specific, focused instructions.